**Post-incident review: a script reused against the wrong Anthropic analytics API**

*What happened.* A nightly job had been collecting Claude Code metrics for our Claude Platform organization with this call to the Claude Code Analytics API:

```bash
curl "https://api.anthropic.com/v1/organizations/usage_report/claude_code?starting_at=2025-09-08" \
  -H "anthropic-version: 2026-10-21" \
  -H "x-api-key: $ANTHROPIC_ADMIN_KEY"
```

An engineer copied the job to collect data for our Claude Enterprise organization. He changed the URL to an endpoint under `https://api.anthropic.com/v1/organizations/analytics/`, where the Claude Enterprise Analytics API lives, and left the key variable alone. The copied job did not work.

*Cause.* `$ANTHROPIC_ADMIN_KEY` held a Console Admin API key, recognizable by its `sk-ant-admin01-...` form. An organization admin had created it on the Admin keys page of the Claude Console (https://platform.claude.com/keys/admin-keys). That key type serves the Claude Code Analytics API, which is part of the Admin API, and it cannot call the Claude Enterprise Analytics API.

*Why it was easy to miss.* Both APIs appear under the Admin API reference, so the engineer took them for one API. They are separate: one is for organizations on the Claude Platform, the other for Claude Enterprise organizations. The headers look alike too, since a cURL call to the Enterprise endpoints also sends `x-api-key` and `anthropic-version`.

*Fix.* We asked the primary owner of the Claude Enterprise organization for an Analytics API key, which is an Enterprise Admin API key made in claude.ai with the `read:analytics` scope. Nobody else can create that key or turn on the Analytics API. The copied job now sends this key in `x-api-key`.

*Follow-up.* Because we run both products, we hold both keys under distinct variable names, and each job reads only its own organization's data.